**Question:** Curious about data handling: once a budgeted Claude Managed Agents session finishes, does its transcript vanish? Someone told me everything on the API is covered by ZDR.

**Answer:** That isn't true for this product. Managed Agents (beta), session budgets included, is not eligible for zero data retention (ZDR). Sessions are stateful resources, and their transcripts persist until you delete them. The single exception is self-hosted Managed Agents under Legacy ZDR. The endpoints this applies to are `/v1/agents`, `/v1/sessions` and `/v1/environments`.

HIPAA eligibility is a separate question with its own answer: Managed Agents is not eligible, and that status applies to all Managed Agents sub-features, so session budgets carry it as well.